**We defaulted everyone on Claude Enterprise to the most capable model at high effort, figuring people will switch down for easy stuff. Reasonable?**

Expect very few of them to switch, because most members never touch the model picker. The default is what the bulk of your usage will run on, and the most capable model at a high effort level is your most expensive configuration. Two changes help. Make a mid-range model the default, either for the whole organization or per role, and cap the effort level a role can use for its routine work. Together these move more spend in Claude Enterprise than most changes to spend caps do.